Whether an interactive Claude Code session in a terminal or the VS Code extension opens in auto mode or Manual mode by default depends mainly on the version. From v2.1.283 on, the answer is `auto`. Before that version, getting `auto` took both a Pro, Max, Ultra, or Team plan and a session that fetches feature flags, and every other session got `default`, meaning Manual. This is Claude Code's built-in default. It changes to Manual if a settings file sets `disableAutoMode` to `"disable"`, or for eligible sessions under the HIPAA configuration on v2.1.285 through v2.1.325.